**Adding a billing breakdown to a query that already has five dimensions**

A Claude cost query grouped by five dimensions has reached the `group_by[]` maximum, yet it can still be split by kind of charge and by kind of token. The two dimensions that do this are exempt from that maximum. They are also exempt from `limit`, so code shouldn't assume that a page has at most `limit` rows. They are `cost_type` (a row per cost type) and `token_type` (token cost as a row per token type), and the beta Usage and Cost Analytics API offers them on the cost endpoint alone.